**Q: Do our Claude Enterprise model restrictions cover every Claude product? Chrome too?**

Not all of them yet. Claude Enterprise model access settings, which control available models and effort caps, are enforced in Chat on web, desktop, and mobile; Claude Cowork; Claude Code in the terminal, cloud sessions, and desktop; Claude for Microsoft 365; Claude Tag; and Claude Design. For Claude Code, the settings apply with CLI version 2.1.199 or later. Two products are not yet supported: Claude in Chrome and Claude Security. Don't count on your model or effort restrictions being enforced in those two.